**Q: What fields do I get back for each page Claude finds in a streamed web search, and how do I tie results to the search that produced them?**

In a Claude Messages API stream, results come in a `web_search_tool_result` block. Its `tool_use_id` equals the `id` of the earlier `server_tool_use` block, which is the block representing the search call, so comparing the two values links results to their search. The block's `content` array holds `web_search_result` items. This one has its encrypted value shortened:

```json
{"type":"web_search_result","title":"Weather in New York City in May 2025 (New York) - detailed Weather Forecast for a month","url":"https://world-weather.info/forecast/usa/new_york/may-2025/","encrypted_content":"Ev0DCioIAxgCIiQ3NmU4ZmI4OC1k...","page_age":null}
```

Besides `type`, the item carries `title`, `url`, `encrypted_content` and `page_age`. Write your parser so that it accepts a null `page_age`, as this example has.